**Q: My understanding is that a skill from data-context-extractor drops test and fraud records permanently, with no way to include them. Correct?**

Not quite. In the template of the data-context-extractor skill (data plugin, Anthropic's anthropics/knowledge-work-plugins repository), the Standard Filters section holds SQL filters that the generated skill always applies unless explicitly told otherwise. They exclude test and internal data, and invalid or fraudulent records:

```sql
-- Exclude test/internal data
WHERE [TEST_FLAG_COLUMN] = FALSE
  AND [INTERNAL_FLAG_COLUMN] = FALSE

-- Exclude invalid/fraud
  AND [STATUS_COLUMN] != '[EXCLUDED_STATUS]'
```

These exclusions are defaults. Beyond the explicit-instruction exception, the template includes a "When to override" list of scenarios, each naming the normally excluded data to include and the condition under which to include it.